A customer who supplied only text specifications and no drawing finds this among the document's assumptions: "This is a budgetary estimate based on the written specifications you provided, for planning only. It is not an offer; we will send a firm quotation on receipt of a released drawing." The heading says Budgetary estimate rather than quotation, while the content remains within the `=== CUSTOMER QUOTE — SENDABLE ===` block. That is how path A lines are presented by quote-build, a skill in the Claude for Manufacturing plugin.